Suppose Claude copies a folder on Windows with `robocopy` and the command ends with a code between 1 and 7. Nothing went wrong: those codes describe an outcome such as files copied, and a real failure starts at 8. Likewise, `Error: Exit code 1` from `where.exe` only says that nothing matched, and the same message from `fc.exe` or `diff.exe` only says that the files are different. These messages can appear in Claude Code's PowerShell tool, which is in preview, even though the command worked.